# Choosing a UI Stack and an Interop Method for the Zoom Video SDK on Windows

The UI Integration Guide for Zoom Video SDK Windows, part of the Zoom plugin in Anthropic's knowledge-work-plugins repository, frames two decisions: which UI framework to build on, and how managed .NET code and native code should call each other.

## Decision 1: the UI framework

- **Performance comes first.** Choose Win32. It uses the Canvas API, in which the SDK renders video directly.
- **The codebase is C++.** Win32 is again the answer, since there is no interop overhead.
- **A WinForms app already exists.** Use WinForms with a C++/CLI wrapper, which the guide calls a natural integration.
- **A modern .NET interface is wanted.** Use WPF with a C++/CLI wrapper, for XAML and data binding.
- **The .NET app must be cross-platform.** The guide suggests considering Avalonia, which resembles WPF but is cross-platform.

## Decision 2: the interop technique

A C++/CLI wrapper is a layer that exposes native C++ classes to C# as managed classes. It is one of several techniques, and the right one depends on the kind of library and the direction of the call:

| Library | Calling app | Technique |
|---|---|---|
| Native C++ | C# | C++/CLI wrapper |
| C | C# | P/Invoke, which is simpler and needs no wrapper |
| COM | C# | COM Interop |
| .NET | C++ | Reverse P/Invoke or COM |

The Zoom Video SDK is native C++, so a C# app that uses it falls in the first row. That is why both .NET recommendations pair the UI framework with C++/CLI. The wrapping patterns that the guide teaches for this case are not specific to Zoom: it presents them as general patterns for any native C++ library.